**The follow-up `messages.create` call after tool use**

The follow-up call is the second Claude API request in a tool-using turn of Anthropic's Python customer support chatbot. It happens after the `tool_result` message, which holds the tool's output, has been appended to the history. It goes through `generate_message`, the wrapper around `messages.create`, so the model (`claude-opus-5-6`), system prompt and tools stay the same. The reply text is appended as an assistant message and returned.

```python
follow_up_response = self.generate_message(
    messages=self.session_state.messages,
    max_tokens=2048,
)
# ... extract response_text from follow_up_response ...
self.session_state.messages.append(
    {"role": "assistant", "content": response_text}
)
return response_text
```